A tutoring app has two kinds of traffic: free trial lessons that the company pays for, and lessons for school districts that pay through their own Claude organizations. While adding the district option, the developer wonders whether every existing API call in the codebase must now be changed to opt in.

It doesn't. The district option is Linked billing, a beta feature of Claude Platform OAuth that lets an app choose, on each Claude API request, whether it or its customer pays. Its beta header is:

```
user-profiles-billing-2026-10-01
```

Only requests that send the `billing_policy` field need that header. The deciding question is whether the field is present. Trial lessons sent without `billing_policy` need no Linked billing header and can stay as they are. Any call that includes `billing_policy`, such as a lesson billed to a district, has to carry the header.